The original of an upload stays intact however much an agent works with it in Claude Managed Agents, which is in beta. Say a session is asked to translate the comments in `app.js`. The agent can read the file, but the translated version has to be saved at a different path in the sandbox, because the uploaded file cannot be modified by the agent. This follows from how mounting works: a file added through a session's `resources` array is mounted as a read-only copy.